**Request** is an option that a member of a Claude Team or Enterprise organization may find on a connector's page in the Connectors directory. It appears in place of a connect button when the connector, a link from Claude to an outside app or service, hasn't been added for the organization. The page may show a note to ask an organization Owner instead. On these plans an Owner adds the connector before members connect with their own account.